**Strict sandbox mode in `managed-settings.json`**

In Claude Code, a `managed-settings.json` file that sets `sandbox.enabled` to `true` and `sandbox.allowUnsandboxedCommands` to `false` turns on strict sandbox mode, in which Claude can't retry commands outside the sandbox with the `dangerouslyDisableSandbox` parameter.

```json
{
  "sandbox": {
    "enabled": true,
    "allowUnsandboxedCommands": false
  }
}
```

This combination has a side effect: when both keys are set this way in managed settings, Claude's iOS Simulator tools can be off on Claude Desktop v5.1231.0 or later.